**`GetRole()` and the removed role types in the Claude API Go SDK v2**

`message.GetRole()` returns a pointer to a message's role as a `string`, or `nil` when none of the union's fields is set. It is available in v2 (API version `2026-10-21`), where the `MessageParamRole` and `BetaMessageParamRole` types and their constants are gone. Code that compared against those constants to reach the content checks the union field instead:

```go
// Before
if message.Role == anthropic.MessageParamRoleUser {
	blocks = message.Content
}

// After
if message.OfUser != nil {
	blocks = message.OfUser.Content
}
```